Claude Tag, Anthropic's product that brings Claude into a team's Slack workspace, supports scheduled jobs and channel watching. These two capabilities sit alongside the basic interaction, in which a team member tags Claude in Slack to hand it work. Teams using Claude Tag can move from one-off requests to work that it runs on its own.